**Q: I finished the prompt methods in the MCP client from the Claude Academy course on Claude with Google Cloud's Vertex AI. How can I try them out?**

Use the client's CLI (command-line interface) and type a forward slash. The prompts available on the Model Context Protocol (MCP) server then appear as commands. Pick one, such as "format", and the CLI asks you to choose values for any arguments that the prompt requires. For "format", that means selecting the document you want formatted. Once you've chosen, the client retrieves the prompt with your values filled in and sends it to Claude. This slash behavior describes the CLI of the course's example client, after its `list_prompts` and `get_prompt` methods are implemented.